# Reply to a colleague: "We were throttled at 40 requests a minute"

You wrote that your transcript reader for Claude Platform's Compliance API received a 429 while sending about 40 requests per minute, and that nothing else under your parent organization was calling the API. That rate is far below the shared limit of 600 requests per minute per parent organization. The body you pasted explains it:

```text
Too many large session transcripts are being read at once. This is not a limit on your organization. Retry this request after the number of seconds in the retry-after header.
```

This is the "server busy reading large transcripts" response. It looks like throttling because it has status 429 and type `rate_limit_error`, exactly as a real rate limit does. Your organization did not exceed the shared limit or any other request budget.

It comes from one place only: `GET /v1/compliance/apps/sessions/local/{session_id}/messages`, which returns messages for a local session (one that ran on a user's machine). A page of a very large session might trigger it, and it can appear with either `order` value.

Please don't grep for the sentence above, since the wording might change. Check whether `error.details.error_code` equals `transcript_read_server_busy`.

To recover:

1. Sleep for the seconds given in `retry-after`.
2. Send the identical request. If it had a `page` value, reuse that value, and if it had none, send none.
3. On another busy response, wait and resend in the same way.
4. Should `retry-after` be missing, use exponential backoff: 1 second first, doubling to a ceiling of 60 seconds.

If tomorrow's run and later ones keep hitting it, contact your Anthropic representative and give them the `request-id` response header.